**Fields of the `notifications` object in `subscriptions/listen`**

The `notifications` object of the Model Context Protocol (MCP) `subscriptions/listen` request selects which notifications a client receives. SEP-2575 (Final, created 2025-06-18) defines four optional fields, shown in TypeScript:

```ts
notifications: {
  toolsListChanged?: boolean;
  promptsListChanged?: boolean;
  resourcesListChanged?: boolean;
  resourceSubscriptions?: string[];
};
```

The three booleans enable `notifications/tools/list_changed`, `notifications/prompts/list_changed` and `notifications/resources/list_changed` respectively. `resourceSubscriptions` is an array of resource URIs. The current MCP specification overrides this preserved SEP where they differ.